The `mcpServers` key in a Claude Code plugin's manifest, `.claude-plugin/plugin.json`, accepts an inline server map, a path to a JSON file, or an array of those. Here it holds an inline map:

```json
{
  "name": "my-plugin",
  "mcpServers": {
    "db": {
      "command": "node",
      "args": ["${CLAUDE_PLUGIN_ROOT}/server.js"]
    }
  }
}
```

If the plugin's `.mcp.json` also declares a server named `db`, the manifest's `db` replaces it.